A consultant's app displays what delegated helper agents found, and in auto mode the panel has started showing a brief note where a full report used to be. The app uses the TypeScript Agent SDK, where the `Agent` tool's result arrives on an `SDKUserMessage` with `tool_use_result` set to an `AgentOutput` object. The panel should render from that object and not parse the `tool_result` text.

A `completed` result's `content` holds the subagent's report, except when the report goes through a `SubagentHandback` tool call. In that case `content` holds only a short note about the hand-back. In auto mode on Claude Code v2.1.271 or later, every subagent that produces a `completed` result reports that way unless it is a fork, and Claude receives the report as a separate message from the subagent. The consultant's panel therefore has to allow for `content` being just the note.